**Checklist, please: which features could the HTTP layer in front of a Claude support chatbot have?**

Anthropic's customer support guidance for Claude Platform names three characteristics such a service could have:

- **Server-Sent Events (SSE):** responses stream from server to client in real time.
- **Caching:** response times can improve and unnecessary API calls can drop.
- **Context retention:** the conversation's context survives when a user navigates away and returns.

They are suggestions for the API wrapper, the HTTP service you build around your chatbot code with something like Flask or FastAPI. At its simplest, that service could take the user's input and return Claude's whole response.